Suppose an agent only has to read one short config file and report a single setting. Passing that step to a second agent would mean writing out the context for it and then waiting through an extra round-trip for the reply. Every delegation carries both costs, which is why a small single-step task is a poor match for multiagent sessions, the beta feature of Claude Managed Agents in which a coordinator agent spawns subagents.